A valid signature and a current release are different things for Claude Enterprise MCP tunnels. cosign confirms the first, and an older signed release satisfies it just as well. Knowing which chart version and which three digests to deploy therefore takes a list other than the registry. You also need somewhere to find the replacement `--certificate-identity-regexp` value should the signing identity change. Both are on the MCP tunnel releases page.